**Three precautions for an unauthenticated tunnel proxy**

Reaching the proxy of a Claude Enterprise MCP tunnel is enough to reach your MCP servers, since the proxy (`mcp-proxy`) never checks who is calling. On a Docker Compose install, the defense is to keep other processes away from it. Limit the people who can start processes on the Linux host. Attach no unrelated container, such as another application on the same host, to the network that Compose sets up. And when you edit the Compose file, leave it without any `ports` entry.